Enabling 30-day retention for a workspace is the step that lets an App Attest app call Covered Models when the organization has legacy zero data retention (Legacy ZDR). Covered Models, including Claude Opus 5.6 and Claude Fable 5.2, require that retention period, and without the setting the iOS or macOS app's Claude API requests to them return a 400 error. The workspace to change is the one the app belongs to. The setting reaches beyond the app, covering that workspace's Developer API key requests too.